With a rack of servers already humming in the back office, a 3D-printing bureau is building an autonomous assistant that prepares print jobs. The developer has picked a model and written the instructions, then stalls on one question: which machine does the work happen on?

Claude Managed Agents (beta) answers this with the environment, which is the configuration for where sessions run. A session is a running agent instance performing a specific task. An environment takes one of two forms:

- an Anthropic-managed cloud sandbox
- a self-hosted sandbox on your own infrastructure

To put its existing servers to use, the bureau chooses the self-hosted sandbox. To leave the sandbox in Anthropic's hands, it chooses the cloud one. The model, system prompt, and tools are not part of this choice, because they belong to the agent definition. Setting up the environment comes after creating the agent and before starting a session.